**I'm writing a Python service on the Claude Agent SDK and want to handle a misconfigured skills list gracefully. What exception should I expect?**

Expect `ValueError`. From Python Agent SDK 0.2.129 onward, `query()` rejects a `skills` list containing an entry that can't work as an exact skill name, and it does so before starting the Claude Code process. The exception text tells you which rule the entry violated. Passing `skills=["docs:*"]` gives:

```text
ValueError: Invalid skill name 'docs:*': wildcard-suffix names are not allowed; list each skill by its exact name.
```

Other triggers include empty names, whitespace padding, a bare `*`, and names containing parentheses, commas, or control characters. Versions before 0.2.129 didn't run the check, so don't rely on this exception there.